Two editors at a news site open the settings of the same headline assistant. The first saves a new prompt. The second pastes in identical text, saves, and gets a 409 error, which surprises the developer because the values already match.

The assistant is an agent on Claude Managed Agents (beta), and the save request included `version`. That field is optional on an update and must be at least 1. When present, it has to equal the agent's current version. The first save moved the version forward, so the second request failed, and matching field values don't change that outcome.

The Python SDK call in question has this shape:

```python
client.beta.agents.update(
    agent.id,
    version=agent.version,
    system="You write concise headlines.",
)
```

The remedy for the 409 is to reread the agent, which supplies the current version, and then retry the update with that number.